A game studio programmer overlaying live camera feeds on a Windows lobby screen notices that his code requests fresh memory for every incoming frame. One performance tip in the Zoom Video SDK raw capture example, part of the partner-built Zoom plugin in anthropics/knowledge-work-plugins, is to pre-allocate the RGB buffer. The buffer needs width × height × 3 bytes. He keeps it as a member of his `IZoomVideoSDKRawDataPipeDelegate`, the class that receives raw frames, stores its current size, and reallocates only when the required size changes rather than on every frame.

```cpp
class OptimizedCapture : public IZoomVideoSDKRawDataPipeDelegate {
    unsigned char* m_rgbBuffer = nullptr;
    int m_bufferSize = 0;

    void onRawDataFrameReceived(YUVRawDataI420* data) override {
        int size = data->GetStreamWidth() * data->GetStreamHeight() * 3;
        if (size != m_bufferSize) {
            delete[] m_rgbBuffer;
            m_rgbBuffer = new unsigned char[size];
            m_bufferSize = size;
        }
    }
};
```